After a deploy, a calendar-scheduling assistant on Claude Fable 5.1 logs this finding on conversations that were already in progress:

```
prefix_binding_mismatch
pattern=tool_schema_changed
```

The developer compares the `input_schema` of every tool against the previous release, finds no difference, and suspects a false alarm. The release did, however, fix a typo in the booking tool's description.

The finding is accurate. Under preserved thinking, the Claude API runs a prefix check confirming that the context before a replayed `thinking` block is unchanged, and it compares tools by name, description and `input_schema`. A description edit and a schema edit are reported with the same word, `tool_schema_changed`, so the pattern name does not reveal which part moved. Debugging should compare descriptions as well as schemas. Conversations already underway should keep the tool text they began with, leaving the corrected wording for new ones.